**System messages as a replacement for rebuilding `system`**

A system message, meaning a `role: "system"` entry in `messages`, lets Claude Platform code append its own instructions without touching the `system` parameter. This matters on models with preserved thinking, where changing `system` fails the prefix check on returned thinking blocks. Code that rebuilds the system prompt with the date, a mode, or instruction files should stop doing so, append instructions as a system message, and state new values in the newest turn. Text that other people can edit needs different handling.